**Q: Structured output run failed in the Claude Agent SDK. Where do I look first?**

Start with the `errors` list on the error result message, and leave the schema alone until you have read it. A run that uses `outputFormat` (TypeScript) or `output_format` (Python) can end in `error_max_structured_output_retries` for two separate reasons: the agent's JSON kept failing validation against your schema, or a model fallback retracted an already-completed output mid-stream and no retry replaced it. The subtype is identical in both cases, so it can't tell you which one happened. The `errors` list does distinguish them. If it points to validation failures, debugging the schema makes sense. If it points to a retraction, the run failed without any validation problem.